An MCP tunnel is one of two ways to give Anthropic access to a Model Context Protocol (MCP) server for the Claude Managed Agents (beta) MCP connector; the other is a directly reachable HTTP endpoint. The connector needs one of them because Anthropic opens the connection. For a server that only your network can reach, you can skip the tunnel: let your self-hosted sandbox worker act as the MCP client and declare the server's tools as custom tools. The server then needs no inbound access from outside, although Anthropic still receives tool definitions, call inputs and results.